`transcripts_storage_required` is an error that the Admin API attach request can return for customer-owned storage in Enterprise Frontier Safeguards (EFS), a beta feature of Claude Platform. It can appear when the request that attaches a bucket to a workspace is sent without the `transcripts_storage` field, for example after Anthropic refused the bucket named there. Two remedies exist: use a bucket that can receive Transcripts and Safety Cases, or contact your Anthropic account team.